**What does `cma-with-egress` actually do, and when does it run?**

It's a script in the sandbox image for a self-hosted Claude Managed Agents server. If the server runs an egress gateway, `cma-with-egress` points the session's tools at that gateway. It runs before the worker starts.

In a custom image, copy `image-build/with-egress.sh` from the release archive to `/usr/local/bin/cma-with-egress` and make it executable. Then get it invoked in one of two ways. You can place it in front of the worker's command, together with the wrapper that clones repositories:

```bash
cma-with-egress cma-with-repositories ant beta:worker run ...
```

Alternatively, have the image run the archive's `kubernetes/sandbox/worker.sh`, which starts the worker with both wrappers.